The Meeting SDK Unreal 5-Minute Preflight Runbook, from the Zoom plugin in Anthropic's knowledge-work-plugins repository, sets out a four-step lifecycle order for a Zoom Meeting SDK integration:

1. Initialize the SDK and register event handlers.
2. Authenticate the SDK session/token.
3. Join or start the meeting or webinar with role-appropriate credentials.
4. Handle in-meeting events and network/media state updates.

The runbook asks developers to confirm this order as the third of its preflight steps.